# Who and what a telemetry record describes in Claude Desktop on 3P

When Claude Desktop on 3P, the third-party deployment of the desktop app, exports OpenTelemetry data, several labels tell the collector where a record came from. Some are supplied by the app, some by the administrator and some by the user.

The app always supplies `process.owner`, the OS login name. The administrator can substitute a different value by defining `process.owner` in the `otlpResourceAttributes` key.

That key, shown in the app as "Resource attributes" and available since 1.5354.0, is an object of names and values added to each span, metric and log. Besides `process.owner`, two names behave in special ways. A value for `enduser.id` outranks the identity of the signed-in user. A value for `service.name` reaches Code sessions only, so it does not rename the service for other telemetry.

Users contribute labels through tags. The beta `usageTags` key, since 18.57950.0, defines tags that users attach to projects and, where the administrator allows it, to chats and sessions; the tags serve your collector or your model provider. Every tag needs a `name` of at most 64 characters drawn from letters, digits, dots, hyphens and underscores. A tag called `client` travels as `claude.project.client`, even when it is attached to a chat or session.

Ratings are another user-generated record. With the boolean `rateChatsEnabled` key (since 20.10192.0) turned on, users can rate Claude's responses in the Claude tab. The collector receives each rating as the event `custom3p_reply_rated`, which identifies the user the same way other events do. Any text the user typed into the rating is included regardless of the `otlpContentCapture` setting, which otherwise selects the content sent unredacted.